Claude 3 Haiku was the model that Clay users particularly embraced once the Claude model family arrived on Clay's sales outreach platform, and Anthropic's case study attributes this to its balance of cost-effectiveness and quality. Adoption of the family was quick. Adam Eldefrawy, a Software Engineer at Clay, said, "You can scale and do a lot more volume on Haiku a lot more cheaply than any other model."